**Q:** A nightly job fetches a file through the Anthropic Java SDK and should overwrite yesterday's copy at the same local path. What's the pattern?

**A:** A download is a binary response of type `com.anthropic.core.http.HttpResponse`. Open it in try-with-resources, then use `Files.copy` on its body with the `StandardCopyOption.REPLACE_EXISTING` option so the old copy is replaced:

```java
import com.anthropic.core.http.HttpResponse;
import java.nio.file.Files;
import java.nio.file.Paths;
import java.nio.file.StandardCopyOption;

try (HttpResponse response = client.files().download(params)) {
    Files.copy(
        response.body(),
        Paths.get(path),
        StandardCopyOption.REPLACE_EXISTING
    );
} catch (Exception e) {
    throw new RuntimeException(e);
}
```

Here `params` holds your download parameters and `path` is the destination as a string. The three arguments to `Files.copy` are the response body, the target path and the copy option. Try-with-resources closes the response when the block ends.